The operations lead at a logistics firm wants staff to keep their private one-on-one chats with Claude in Slack but stop pulling it into small ad hoc group conversations. She searches the admin settings for a switch that does just that and finds none. Claude Tag, which is Claude working in Slack on Team and Enterprise plans, has no setting that covers group DMs alone. Group DMs follow the same `Allow direct messages` toggle and the same `Who can tag Claude` setting as one-to-one DMs, both on the Claude Tag page. Turning off `Allow direct messages` would end the group conversations, but it would end the one-to-one chats as well. Group DMs also stop wherever Claude Tag is switched off for the workspace.